The "help" component of FDE App, a plugin in the Claude marketplace, covers three things according to the plugin's listing: what FDE App can do, how to do something with it, and what to do next for the company. The listing says help works from what the library holds and from the follow-ups that are due.